**`.addBeta(...)` placement in nested batch builders?**

*Claude Java SDK. There are three levels: `BatchCreateParams`, `Request`, `Request.Params`. I expected it next to `.model()`.*

It belongs on the top level. For a Message Batch, `.addBeta(...)` goes on the outer `BatchCreateParams` builder, not on the per-request `BatchCreateParams.Request.Params` builder where `.model()` lives. Use the beta params class and submit through `client.beta().messages().batches()`:

```java
import com.anthropic.models.beta.messages.batches.BatchCreateParams;

BatchCreateParams params = BatchCreateParams.builder()
    .addBeta(betaName) // the beta feature you need
    .addRequest(BatchCreateParams.Request.builder()
        .customId("ticket-42")
        .params(BatchCreateParams.Request.Params.builder()
            .model(modelId) // a model that supports that beta
            .maxTokens(16000L)
            .addUserMessage("Classify this support ticket")
            .build())
        .build())
    .build();
```

The inner builder keeps the settings for an individual request, such as model, token limit, messages and tools.